Priya is building a storefront and wants Claude to start the local web server, then keep editing components while it serves pages. Her old habit was to open a second terminal and launch the server herself, because a server is a long-running process and she didn't want Claude stuck waiting on it.

Claude Code's Bash tool, which lets Claude run shell commands, handles this directly. For a long-running process such as a dev server or a watch build, Claude can set `run_in_background: true` on the call. The command starts as a background task, and Claude carries on with other work while it runs. Priya can simply ask Claude to start the server in the background. When she wants to see what is still running, or shut the server down, she types `/tasks`, which lists background tasks and lets her stop them.